An event-planning startup's engineer has created an agent named `Quickstart agent` on a self-hosted Claude Managed Agents Compose stack (development, not production). Now he wants a live conversation he can refer to in later commands without copying identifiers around.

He needs a session, which takes an agent ID and an environment ID. In the terminal where the `ant` CLI targets his server, three commands find both and capture the result:

```bash
AGENT_ID=$(ant beta:agents list --format raw \
  --transform 'data.#(name=="Quickstart agent").id' --raw-output)
ENVIRONMENT_ID=$(ant beta:environments list --format raw \
  --transform 'data.#(name=="compose-sandbox").id' --raw-output)
SESSION_ID=$(ant beta:sessions create --agent "$AGENT_ID" \
  --environment-id "$ENVIRONMENT_ID" --transform id --raw-output)
```

`compose-sandbox` is the stack's environment name. The last command creates the session and keeps its ID in `SESSION_ID`, ready for `ant beta:sessions connect "$SESSION_ID"`.